Deletion of a Claude Console organization calls for two checks by the Console Admin beforehand. The first is confirming which specific Console organization needs to be deleted. The second is making sure that the organization's users are notified before the deletion takes place, because the action affects every user within that organization.